**Keeping the permanent part cached when the daily part changes**

A news-briefing bot on the Claude API has unchanging tools, a digest replaced each morning and a chat that grows per message. Prompt caching matches prefixes, so a new digest invalidates every breakpoint at or after it, while a breakpoint placed before the digest is unaffected. Each change in update frequency deserves its own breakpoint. The top-level automatic mode supplies only one, so a layered prompt like this needs explicit `cache_control` markers on the blocks that end each layer.